Yuki manages a three-person design studio. Project notes sit in one app, files in a shared drive, and to-do lists on a board. There is also an in-house web service that accepts plain HTTP requests, and she wants Claude to reach that too.

For files and tasks, the Zapier connector for Claude covers Google Sheets, Airtable, Notion, Google Drive, OneDrive, Dropbox, Asana, Trello, ClickUp, and monday.com. If the studio uses Notion, Dropbox and Trello, all three are named there. For the in-house service, the connector offers Webhooks by Zapier, which makes GET or POST requests. Those are the two request methods the Zapier listing names, so Yuki would ask Claude for a GET or a POST, depending on what her service expects.